Two features of a horror-anthology writing app share a retry helper. One feature makes plain Claude API requests, and the other can pick up unfinished turns. When the plain feature receives a fallback credit token, the helper retries with the other feature's settings, and a 400 comes back.

Those settings enable Resumable Messages, the beta (header `resumption-2026-10-08`) that continues a turn with a resumption token. The two tokens are different things. A fallback credit token originates from a request made without Resumable Messages, so its retry has to be made the same way, with no `resumption` in it.

A request that carries a fallback credit token but no resumption token fails as an `invalid_request_error` with `resumption_token_required` in `error.details.error_code`. The helper should leave `resumption` out whenever it retries with a fallback credit token.